**Q: If I cap the Claude advisor with `max_tokens`, does it write its normal long answer and then get chopped off wherever the limit lands?**

Truncation is only part of the mechanism. When you set `max_tokens` on the advisor tool definition in the Messages API (type `advisor_20260301`, beta), the server also passes the advisor model its remaining-token budget. The advisor, which is the stronger model your executor consults mid-task, then shapes its response to fit that budget. A cut is still possible. On Anthropic's hard reasoning benchmark, a cap of 2048 truncated about 0 percent of calls, while the minimum of 1024 truncated around 10 percent. A truncated call is marked with `stop_reason: "max_tokens"` in its result.